**Q: I'd like my web page to listen to the mic and show new transcript text every few seconds. Can I do that with Zoom Scribe without moving to RTMS?**

The `scribe` skill in the partner-built Zoom plugin for Claude describes a way to do it without RTMS, its route for truly live media streams. The browser captures audio with `MediaRecorder` and flushes one chunk every 5 seconds. Your backend accepts each chunk as a normal fast-mode upload (the single-file mode) through the async wrapper. The frontend polls by request ID and appends transcript chunks in order.

The skill warns that this is only pseudo-streaming over repeated file uploads. It is best kept as a lightweight demo or constrained fallback.